A hospitality group has built dozens of instruction folders for Claude, covering menus, room inventory and event bookings. One developer explains when to use his catering folder deep in its instructions, and asks whether he can add a second summary line for weddings.

He cannot: an Agent Skill has exactly one `description` field. Claude relies on that field to select the right Skill from potentially 100+ available ones, so it has to hold enough detail for Claude to decide when this Skill applies. The remainder of `SKILL.md` is for implementation details.

He should move the selection cues into the one description, which allows up to 1,024 characters:

```yaml
description: Builds catering quotes and menus. Use when the user asks about weddings, banquets, or event catering.
```